`bundle_id` and `domain_id` are the two path parameters of Delete Bundle Domain, the beta Claude API method that deletes a Claude Tag Bundle Domain. Both are strings. `bundle_id` is the Bundle's identifier and starts with `capp_`, while `domain_id` is the Bundle Domain's identifier and starts with `apr_`. They fill these positions in the path:

```
/v1/organizations/claude_tag/bundles/{bundle_id}/domains/{domain_id}
```